Turning a user's camera on or off, or moving to a different camera during a session, is handled through the media stream in the Zoom Video SDK for Web. The partner-built Zoom plugin's guide pairs each job with a method: camera on is `stream.startVideo()`, camera off is `stream.stopVideo()`, and a camera change is `stream.switchCamera(deviceId)`. The stream is obtained only after the session join finishes.

```javascript
const stream = client.getMediaStream();
await stream.startVideo();
await stream.switchCamera(deviceId);
await stream.stopVideo();
```